**Q: Installed the Telegram plugin in Claude Code, set the token, messaged my bot. Silence. What did I miss?**

Most likely the relaunch. The plugin's MCP server, which logs into Telegram as your bot, won't connect unless Claude Code is started with the channel flag. Exit your current session and start a new one like this:

```sh
claude --channels plugin:telegram@claude-plugins-official
```

Leave that session running and send the bot a direct message (DM) again. During first-time setup it should answer with a 6-character pairing code. For a bot that doesn't respond to a DM, the plugin's README gives this same check: make sure your session is running with `--channels`.